**Q: New to this. When enabling a Claude API federation rule for a workspace, which ID goes where? Do both go in the body?**

They go in different places. In the Claude API's beta Add Federation Rule Workspace endpoint, the federation rule's ID is a path parameter named `federation_rule_id`, a string placed in the URL:

```
POST /v1/organizations/federation_rules/{federation_rule_id}/workspaces
```

The workspace is identified by the body parameter `workspace_id`, also a string. Its value is the workspace's tagged ID, like the one in this JSON body:

```json
{
  "workspace_id": "wrkspc_01AbCdEfGhJkLmNpQrStUvWx"
}
```

So the URL says which rule you are enabling, and the body says which workspace you are enabling it for. Both must belong to your organization.